**Three labels for what a fresh reviewer finds in a fix**

A fix might open a new attack route, leave the original exploit reachable some other way, or sit near an older, unrelated problem. The Claude Security plugin for Claude Code labels these `opened`, `still_reachable` and `set_aside` respectively, as reported by a fresh `scan-researcher`.

```json
{ "kind": "still_reachable", "text": "GET /thumb?name=../../etc/passwd reaches the same unconfined attachment_path helper through the thumbnail handler" }
```

Such `{kind, text}` items make up the `attack_paths` list in `patches.json`. A `patch_written` entry must include that list even when it is empty (`[]`).